**Q: What will I actually be able to do after AI Fluency for Scientists?**

Claude Academy's beta course AI Fluency for Scientists lists three abilities that you should have by the end. The first is getting help with the analysis of sensitive data without sharing that data. The second is asking for answers you can check, meaning answers that show their code, assumptions and sources. The third is handing off a whole workflow, along with testing whether you can trust the result that comes back. You practice these mostly through hands-on exercises in Claude, in lessons of 2 to 7 minutes each, and no earlier AI experience is required.